A platform engineer is tracing why a build folder disappeared from a developer's laptop. She searches the logs of the company's model gateway for the moment the developer approved a command and finds no such event.

With Claude Desktop on 3P, which routes inference through a third-party provider, an LLM gateway sees model requests and responses. It doesn't see session events recorded on the device, such as permission decisions. That gap is why admins should decide what to capture before rollout.

The app's other monitoring route is OpenTelemetry export to the company's own collector, which sends metadata only by default. To include the shell commands Claude runs in that export, she adds `toolDetails` to the `otlpContentCapture` setting. Long commands are shortened, so the export may not show a lengthy command in full.